**Q: Can I use Attach Bundle to get Claude Tag going in a brand-new Slack channel? Also, does it work on a group DM?**

No on both counts. Attach Bundle in the beta Claude Tag API (POST `/v1/organizations/claude_tag/bundles/{bundle_id}/targets`) attaches a Bundle to a Slack channel or a Slack workspace, and that channel or workspace has to be set up beforehand. Attaching never performs channel setup, so a new channel needs to be set up first and have the Bundle attached afterward.

Group direct messages are excluded altogether. A group direct message takes no Bundle, and a request to attach one to it returns 400.